A nonprofit's only lawyer has no legal database linked to her setup and wonders how far to trust the citations in an answer about meal breaks.

The wage-hour-qa skill in Anthropic's claude-for-legal employment-legal plugin tells Claude to check, before answering, whether a legal research connector is reachable: Westlaw, CourtListener, or a firm-configured research MCP. If none returns results or none is configured, that goes in the **Sources:** line of the reviewer note, not a standalone banner. Citations recalled from training data keep their inline `[model knowledge — verify]` tags.

Pinpoint cites (volume/page/subsection) carry the highest fabrication risk, the skill warns, so those get spot-checked first. Cites should be checked against Westlaw, CourtListener, the relevant state agency's site or the firm's research tool. The skill notes that fabricated or misquoted citations in filings or formal advice have resulted in sanctions.